**Who makes the Lumen plugin in the Claude marketplace, and what is it for?**

Ory Corp makes Lumen. It appears in the Claude plugin marketplace, where its listing describes it as "Precise local semantic code search via MCP." Semantic search means finding code by what it means rather than by matching exact text, and MCP is the Model Context Protocol, the route through which Claude reaches the search. The word "local" signals that the search runs on your own setup. The "precise" label is the listing's own wording for the Ory Corp plugin, so read it as the description Lumen is published under.